**Q: Will Claude's prompt caching pick up a reworded version of text I sent earlier? And if not, is it ever useful in practice?**

No to the first question. Claude's prompt caching, which reuses processing work from earlier requests, requires exact matches. It is only useful when your application repeatedly sends the same content, and a reworded passage is not the same content.

In practice, exact repetition happens extremely frequently in two kinds of software. In conversational applications, each follow-up request includes the original user message and Claude's previous response along with the new message, so earlier content is sent again. In document analysis workflows, the same document is referenced across multiple requests. In both cases Claude can read the saved work for the repeated content instead of reprocessing it.